**Read-only ECR, CodeArtifact and S3 policies on the self-hosted Agent Proxy's AWS identity: harmless?**

Not necessarily. Read-only policies for Amazon ECR, AWS CodeArtifact, and Amazon S3 can contain calls that hand back a token. That token is usable outside the self-hosted Agent Proxy until it expires, which can be as long as 12 hours. Unless your Claude Code sessions need those calls, leave them out of the identity's policy.

The proxy also has a `credentials` type of block, which covers the token calls for ECR, CodeArtifact, S3 Access Grants, and S3 Express. You enable blocks through `SELF_HOSTED_AGENT_PROXY_BLOCK_DANGEROUS_CLOUD_CALLS`. They're off by default and best effort, so depend on the policy itself as the limit.